**Off-limits names for new custom tools**

Off-limits names for a new custom tool in Claude Managed Agents (beta) fall into three groups:

- Anything that starts with `mcp__`.
- Anything that starts with `ant__`.
- The name of a built-in agent tool: `bash`, `read`, `write`, `edit`, `glob`, `grep`, `web_fetch` or `web_search`.

A custom tool is one that you define and your application runs. A request that gives a new one a name from any of these groups returns a 400 error.